**Who should judge a change that Claude Code wrote?**

A few lines of explanation can stand in front of many modified files, and the Claude Code session that produced both the explanation and the edits is frequently a weak judge of its own work. Two checks address this. First, you read each change personally before accepting it. Second, Claude examines the work once more without anything the authoring session read or decided. That second check is a review from a clean context, which Claude Code provides through the `/code-review` command.